The OneSignal MCP server, a Model Context Protocol connector in the Claude marketplace, offers AI agents tools for custom events and for exporting data from OneSignal's customer engagement platform. Custom events are handled by `create_custom_events` and `get_custom_events`. Exports in CSV (comma-separated values) form are handled by `export_audience_activity_csv` and `export_subscriptions_csv`, named for audience activity and subscriptions respectively.